A freelance designer is picky about how objects sit on a slide. Before she lets Claude help with client decks, she wants to know whether the add-on she is considering has tools named for lining things up and spacing them, or only for typing text.

The Zoho Show plugin in the Claude marketplace lists a group of five anchoring tools, all beginning with `createSdkPresentationAnchoring`:

```
createSdkPresentationAnchoringAlign
createSdkPresentationAnchoringDistribute
createSdkPresentationAnchoringFeasibility
createSdkPresentationAnchoringSnap
createSdkPresentationAnchoringStatus
```

Align, Distribute and Snap are the names closest to her question about placement, and Feasibility and Status complete the group. These five sit among the plugin's 24 tools, and its listing says decks come together with shapes and layouts as well as text.